**I already put retrieved examples in my classification prompt. Surely asking Claude to reason first is just extra tokens for nothing?**

It did add accuracy in the Claude Cookbook guide "Classification with Claude" (May 19, 2024). That guide's insurance ticket classifier used RAG, which retrieves similar labeled tickets as few-shot examples, and reached 94% on 68 test tickets with some ambiguous edge cases left over. Adding chain-of-thought, where the prompt has Claude think step by step in `<scratchpad>` tags before giving a `<category>`, lifted accuracy to 97% and resolved most of those edge cases.

The explanation given is that reasoning explicitly through each decision helps Claude separate ambiguous cases. Telling "I have a question about my bill" from "This charge seems wrong," for instance, depends on intent and tone.